**Q: A teammate changes Claude Code settings by clicking in `/config`, and scrolls the `/model` list with the wheel. I assumed those panels were keyboard-only. What am I missing?**

Both work in fullscreen rendering, the research-preview renderer of the Claude Code CLI, on recent enough versions.

From Claude Code v2.1.271, you can click a setting's value in the `/config` panel to change it and scroll the settings list with the mouse wheel.

From v2.1.280, the wheel also scrolls a select or multi-select menu that has more options than it shows at once, such as the `/model` list in a short terminal window. The pointer has to be over the menu's options for the wheel to move the list. Check your version, and run `/tui` to confirm fullscreen is active.